Before launch, the author of a marathon-training planner lists every way a turn can end. Claude Opus 5.6 saves weekly plans through a tool, and her hand-written streaming loop in the Anthropic Python SDK currently handles just "finished" and "wants a tool".

The field to read is `response.stop_reason` on the final message, tested in this order before any tool runs:

```python
if response.stop_reason == "pause_turn":
    messages.append({"role": "assistant", "content": response.content})
    continue
if response.stop_reason == "schema_enforcement_failed":
    raise RuntimeError("output never matched the schema")

tool_uses = [b for b in response.content if b.type == "tool_use"]
if response.stop_reason in ("end_turn", "refusal") or not tool_uses:
    break
if response.stop_reason == "max_tokens":
    raise RuntimeError("tool input truncated; retry with a higher max_tokens")
if response.stop_reason != "tool_use":
    raise RuntimeError(f"stopped early: {response.stop_reason}")
```

A paused turn is re-sent, a schema failure raises, and a finished, refused or text-only turn ends the loop. Truncated tool input and unexpected values raise, so only `tool_use` reaches execution.